A script that Amara runs in an Anthropic-hosted Claude Code cloud session with **Limited** network access fails in two ways: text requests to the Claude API come back forbidden, and file uploads come back not found. It looks like two separate bugs.

Both symptoms match one block. Starting the week of December 14, 2026, sessions with **None** or **Limited** access fail some calls made with another organization's credential, and Amara's Claude Console key counts as one. With an API key, most blocked calls return HTTP 403 with this message:

```text
Access restricted by network policy. Contact IT Administrator.
```

File uploads and downloads return HTTP 404. Some Managed Agents errors start with `Requests sent from a sandbox with restricted network access` or `The organization that sent this request is not allowed from this sandbox`. To keep her key, Amara can run the script on her machine, in CI, or on her servers.